**Q: How seriously should I take what `/claude-api build-eval` produces? I assumed it was a quick smoke test for demos.**

The standard is higher than that. `/claude-api build-eval`, the `claude-api` skill's command for building an eval for a Claude-powered app, aims for an eval that could be used to make deploy decisions. An eval here means input examples, a way to run the app on each, and a way to grade each output. If you migrate to a new model, rewrite a prompt or add a tool, the results should be solid enough to inform whether that change ships. The workflow also pauses for your explicit approval of both the inputs and the grading method before building on them.